**Decision guide: which Claude Tag control is an enforced boundary?**

Claude Tag, Claude working in Slack on Team and Enterprise plans, has two kinds of controls. `How Claude participates` (a per-channel setting) and the muting commands are guidance that Claude Tag follows. They are not enforced, and no organization-wide mention-only setting exists. When a security team wants an enforced boundary, choose from the following controls by what needs to stop.

| Goal | Enforced control | Effect |
|---|---|---|
| Cap new work | The spend limit | Stops new work in a channel once either limit is reached |
| Limit the audience | `Who can tag Claude` | Decides who can use Claude Tag at all |
| Keep a tool out of members' requests | A connector blocked under Organization settings › Connectors | Stops that connector when a member's own connectors serve their request in a channel |
| Turn off one area | `Enable Claude Tag in this workspace` or `Enable Claude Tag in this channel`, turned off | Stops that workspace or channel |
| Turn off everything | `Enable Claude Tag`, turned off | Stops everything, direct messages included |

The last switch is at the top of the Claude Tag admin page. On the earlier admin page it reads `Enable Claude Tag for your organization`.

The per-scope switches, where a scope is a workspace or a channel, are an Enterprise-plan capability, and they carry one exception. A scope beneath the one you turned off stays on if it has its own On setting, and it remains on until it is set back to `Inherit`. After switching off a workspace, check its channels for their own On settings.